Ingrid maintains her company's component library, and she is tired of mockups that use buttons and cards which don't exist in the product. Each one costs her an afternoon of explaining what the real components look like.

Claude Design can build from the library itself. In Claude Code, Ingrid runs this command to pull in a design system, meaning the brand's colors, typography and component patterns:

```
/design-sync
```

One or several design systems can be brought in from a GitHub repo, design files, raw uploads or a local codebase. After that, everything built in Claude Design starts from the existing components. Claude works with the real design system components, checks its own output against the design system, and makes corrections before the result is shown. On Team and Enterprise plans, sharing a design system with the whole organization requires an Owner or Primary Owner.